**Why a text block in a human message can be empty**

An empty `text` value in a human message from the Claude Compliance API's Get chat messages endpoint can be the place where the app added its own note for the assistant, since the wording of those notes is left out of the export. Messages sent before 2026-10-09 are the exception, with notes included in full. Added text of other kinds does appear, possibly with content chosen by the user or their app. The withheld notes are marked by `added_as_context` being true.